**Should a rotation checklist include revoking an API token?**

Not for a Helm-deployed MCP tunnel that uses programmatic access. An operator writing a runbook for tunnel token rotation on Claude Platform, where MCP tunnels are a research preview, might add a line for retiring the credential that the chart used to call the Tunnels API. That line can be left out: there is no API token to revoke, because the chart's setup component proves its identity through Workload Identity Federation.